**Q: I've got a script that creates Confluence pages, and now my team wants it to publish blog posts too. How much do I have to rewrite?**

Very little. The Confluence Cloud REST API reference in the confluence-api skill of Anthropic's claude-tag-plugins repository says blog posts have the same shape as pages, so you swap the resource name. `GET /api/v2/blogposts` lists posts and accepts the same params as the pages list. `PUT` and `DELETE` on `/api/v2/blogposts/{id}` update and delete a post under the same version rules as pages: an update sends the version number you read plus 1, or it gets a `409`.

Watch the create call. `POST /api/v2/blogposts` has no `parentId`, so remove that field from your page body:

```
{"spaceId","status","title","body":{...}}
```